Four kinds of input can bring a contract into review in Anthropic's Commercial Counsel plugin: a file path, a Drive link, an ID from a CLM (contract lifecycle management) system, or text pasted in directly. When nothing has been provided, Claude is instructed to ask for the agreement. Attaching an inbound agreement, or saying "is this NDA okay", "check this MSA", "look at this SaaS agreement" or "review this contract", is the cue for the skill that takes these inputs, `/commercial-legal:review`.

```
/commercial-legal:review https://drive.google.com/file/d/ABC123
```